A home-appliance repair chain labels its Claude projects by `region` and its chats by `technician`. A weekly cost export that crosses the two labels returns a `400` error, while the export by `technician` alone runs fine.

The second label changes the limits. On the Claude usage and cost endpoints (beta, header `analytics-usage-cost-2026-08-24`), grouping by a chat and session tag together with any other tag, project tags included, falls under the limits for grouping with another dimension. The longest range is 3 days, and `1h` and `1m` buckets aren't supported.

```
group_by[]=tags.claude_apps[technician]&group_by[]=tags.claude_project[region]
```

The export should cover the week with several requests of at most 3 days each. This request uses two of the five tags allowed in `group_by`, since both kinds of tag count toward that limit. Neither kind counts toward the separate limit of five dimensions.